A travel-booking startup adds a second agent to its self-hosted Claude Managed Agents server, which sends model calls through the team's own proxy under `inference.provider: gateway`. The itinerary agent on `claude-opus-5-6` works. The new fare-alert agent names `claude-sonnet-5`, and the server refuses it.

The place to look is `inference.gateway.model_map`. It maps each model ID that an agent can name to the ID that the gateway expects, and the server refuses a model that has no entry. For a gateway in Amazon Bedrock's InvokeModel format, the `gateway` block with both models looks like this:

```yaml
inference:
  gateway:
    url: "https://llm-gateway.example.com/v1/model/{model}/invoke"
    format: bedrock-invoke
    model_map:
      claude-opus-5-6: "us.anthropic.claude-opus-5-6"
      claude-sonnet-5: "us.anthropic.claude-sonnet-5"
```

Every `model_map` value should be quoted. The agents go on naming their models by Claude API ID.